A graduate student in combinatorics is watching a long automated proof attempt in Claude Code. Three of the five parallel helpers have already reported back, and she wonders why nothing has checked their results yet.

She is running `/math-proof:siege`, the multi-agent skill of the math-proof plugin in anthropics/claude-plugins-official. In that skill, a wave is one batch of questions written by the judge sub-agent. Running a wave means launching one worker per query file, either `math-proof-worker` or `math-proof-worker-deep`, all in one message. The orchestrating session runs the bookkeeping command only when every worker has returned, because a worker still running is still writing its file:

```
SCRIPT answers DIR {Q1} {Q2} …
```

Here `SCRIPT` is the bookkeeping script, `DIR` is the run directory, and each `{Q}` is the stem of one of the wave's query files.